**Q: Our CFO treats old code as a maintenance line item. Does Anthropic's modernization guide see it as anything more than that?**

Yes. The opening chapter of Anthropic's Code Modernization Playbook is titled "Modernize – or get left behind," and its argument is that leaving a software stack as it is costs more than the upkeep of technical debt. In the playbook's words, the decision not to re-architect "goes beyond the maintenance cost of technical debt—it represents a fundamental threat to your company's competitive advantage." Anthropic frames the choice as a question of whether the company stays competitive. The chapter acknowledges that a never-ending list of features to build and stakeholders to appease can make it nearly impossible to find time or resources to future-proof a codebase.